Anthropic's Complete Guide to Building Skills for Claude gives first-time skill builders a reading order: start with the Best Practices Guide, then consult the API docs as needed. Its list of official Anthropic documentation has four entries, namely the Best Practices Guide, the Skills Documentation, the API Reference and the MCP Documentation. The Best Practices Guide is the one it names as the starting point.